An engineering manager learns that one of his developers wants to submit an improvement to Anthropic's command-line tool. Before approving it, he asks what terms will apply to the code once it has been contributed.

The tool is `ant`, the official CLI for the Claude Platform, and its code is in the GitHub repository anthropics/anthropic-cli. The repository's CONTRIBUTING.md file states the terms directly: "By contributing to this repository, you agree that your contributions are licensed under the Apache License, Version 2.0". It points readers to the repository's `LICENSE` file.

The agreement follows from the act of contributing. If the developer contributes the improvement, it is licensed under the Apache License, Version 2.0, and the manager can read the `LICENSE` file before deciding.